Stacked discounts are possible when prompt caching is used inside Claude's Message Batches API. Batching reduces costs by 50 percent for asynchronous Messages requests, and the pricing discount from caching content marked with `cache_control` can combine with it for greater savings. The caching part is not assured, since cache hits in batches are best-effort. Depending on traffic patterns, users typically see hit rates from 30 percent to 98 percent.